Each of Claude Haiku 5.5, Claude Sonnet 5.5 and Claude Opus 5.5 has beta support for compaction and preserved thinking wherever the feature is listed. That covers the Claude API, Claude Models on Google Cloud (Google managed), Microsoft Foundry hosted on Anthropic, Microsoft Foundry hosted on Azure, Amazon Bedrock and Claude Platform on AWS. The feature, used through the Messages API with the `compact-2026-09-04` header, lets thinking in turns kept after an API-written summary stay valid.